**Q: I've got JWT access tokens arriving at my TypeScript MCP server. How do I check that they're genuine and meant for me?**

The TypeScript authorization example for the Model Context Protocol (MCP), protocol version 2026-07-28, uses the `jose` library. It builds a remote key set from the `jwks_uri` field of the authorization server's metadata, then passes each token to `jwtVerify`:

```typescript
import { createRemoteJWKSet, jwtVerify } from "jose";

const jwks = createRemoteJWKSet(new URL(String(oauthMetadata.jwks_uri)));

const { payload } = await jwtVerify(token, jwks, {
  algorithms: ["RS256"],
  issuer: ISSUER,
  audience: MCP_SERVER_URL.href,
  requiredClaims: ["exp"],
  clockTolerance: 30,
});
```

That call checks four things: signature, issuer, audience and lifetime. `ISSUER` is the exact `issuer` from the metadata, and `MCP_SERVER_URL` is your server's URL. Adjust the algorithm or audience if your authorization server uses different ones.